**Q: Our service launches headless Claude Code runs, and I'd like them linked to the caller's distributed trace. How do I pass the trace context in?**

Use the environment. Claude Code 2.1.110 (April 15, 2026) made SDK and headless sessions read two variables, `TRACEPARENT` and `TRACESTATE`, for distributed trace linking. Have your service set them to its current trace context in the environment of the session that it starts, and the session picks them up from there.

The change was announced for SDK sessions and headless sessions, so your setup is in scope. Verify with `claude --version` that the installed version is 2.1.110 or later.